**I'm new to M&A. When the OffDeal case study talks about "buyer sourcing," what does a banker actually do?**

Buyer sourcing, as Anthropic's case study of the investment bank OffDeal describes it, means finding the right 300 to 400 potential acquirers for a business out of millions of companies and tens of thousands of private equity firms. An experienced banker would typically use roughly 10 different approaches. These range from checking past deal activity to scanning company websites for active acquisition mandates and current portfolio investments. The banker works across all of the approaches simultaneously rather than one after another, using findings from one method to refine another. OffDeal encoded this expertise into a skill for its Claude-based agent, Archie.